**Mocking the response for a test suite**

Henrik tests software for a ferry booking service. His team's code starts an agent deployment on demand, and he wants a fake reply for unit tests so that they run offline. He needs to know what the successful HTTP reply looks like.

The call is Run Deployment Now, the Claude API's beta endpoint at `POST /v1/deployments/{deployment_id}/run`. Anthropic's example 200 response has eight top-level fields: `id`, `agent`, `created_at`, `deployment_id`, `error`, `session_id`, `trigger_context` and `type`, with `type` set to `"deployment_run"`. Henrik can base his fixture on it:

```json
{
  "id": "id",
  "agent": {
    "id": "agent_011CZkYqphY8vELVzwCUpqiQ",
    "type": "agent",
    "version": 1
  },
  "created_at": "2019-12-27T18:11:19.117Z",
  "deployment_id": "deployment_id",
  "error": {
    "message": "message",
    "type": "environment_archived_error"
  },
  "session_id": "session_id",
  "trigger_context": {
    "scheduled_at": "2019-12-27T18:11:19.117Z",
    "type": "schedule"
  },
  "type": "deployment_run"
}
```

This is a `BetaManagedAgentsDeploymentRun` object, the record of one deployment execution.